**What controls whether Claude Code's sandbox hides `~/.ssh` and `~/.aws`? Also, my test service only speaks plain HTTP and needs a masked credential.**

The first is `sandbox.credentials.preset`, which chooses whether the Bash sandbox in Claude Code hides common credential locations such as `~/.ssh` and `~/.aws`.

For the second, `sandbox.credentials.allowPlaintextInject` lets masked credentials reach plain HTTP services on trusted test networks. Masking is one of the ways `sandbox.credentials` handles credential files and variables for sandboxed commands, alongside denying them.

Both keys can be set only in user settings (`~/.claude/settings.json`) or in managed settings from your organization. The project file `.claude/settings.json` and the local file `.claude/settings.local.json` are not valid for either.